**Does revoking our customer-managed key stop Claude API traffic immediately?**

*I'm writing a runbook for our Enterprise Frontier Safeguards workspace and listed "revoke key" as an instant off switch. Is that accurate?*

No, correct that line. On Claude Platform, when a workspace's customer-managed encryption key is revoked or disabled after it has taken effect, requests can keep succeeding for up to an hour. Once that window passes, requests to the workspace fail.

Your runbook should note two things. Revocation doesn't guarantee an immediate stop, because calls may still go through during that hour. Successful calls right after a revocation also don't show that the workspace is healthy, because failures follow. Enterprise Frontier Safeguards (EFS) is in beta.